**If a dream makes bad merges, how do I roll my memory store back?**

*I assumed it rewrites the store in place, so I went looking for an undo call.*

There is nothing to roll back, because a dream in Claude Managed Agents never modifies the memory store that you pass in. A dream is a job in which Claude reorganizes an agent's memory using past session transcripts, and it writes its result to a separate output memory store. You end up with two stores: the untouched original and the new one. Review the output, and if the merges look wrong, discard it by deleting or archiving it and carry on with the original. Dreams are in research preview on the Claude API.